**Will the next message end the open scripts?**

That depends on the thread and the stop in a Claude Managed Agents (beta) session with async tools. For a subagent's thread, every stop except the budget makes the next message to it end scripts. For the primary thread, the sole trigger is a `session.error` with `retry_status` type `exhausted` that arose outside a model request, and scripts can make new calls until then. A message arriving after the thread is idle doesn't end them, scripts waiting solely on you are spared, and errors raised as a thread starts running again fall outside this rule for a message that ends scripts.